**Our build servers have their own Claude Code managed settings. Does the `refuse` we set in Claude Desktop still hold for SSH sessions there?**

Not necessarily. Claude Code managed settings on an SSH host replace your Claude Desktop policy unless `parentSettingsBehavior` in them is `"merge"`. Settings that come from a policy helper replace it either way. When your policy is replaced like this, `sshHostSandboxUnavailable` set to `refuse` applies only if settings on the host turn a sandbox on.

Look beyond the host as well. Server-managed settings or settings from a Claude apps gateway can replace your policy on every host. That includes a host with no managed settings at all and a host whose managed settings set `"merge"`.